**Putting a checkpoint between deciding and doing**

A Skill author who worries that Claude will slip during a complex, open-ended job can separate the decision from the action. Claude first analyzes the input and records what it intends to do in a structured plan file. A script then validates that file, and only afterward does Claude execute the work and verify the result. In Agent Skills authoring, this sequence of analyze → create plan file → validate plan → execute → verify is known as the plan-validate-execute pattern, and its purpose is to catch errors early.